**Did Pendo pick Claude from day one for Novus?**

No. According to Zain Lakhani, Pendo's Chief AI Officer, the company started with a different provider and tried to build its own harness for Novus, its product that detects and fixes usability issues. Pendo then noticed that internally nobody on its engineering team was using that provider for their own coding. That observation led the company to look at Claude Code, and from there it found Claude Managed Agents, the Anthropic suite of APIs for cloud-hosted agents on which Novus now runs.